**Decision guide: does "Claude for Investing Teams" fit your role?**

Anthropic offers "Claude for Investing Teams" as an on-demand webinar. Four questions help an investment professional decide whether to watch it.

**Do you hold one of the intended roles?** The session is aimed at people in private-markets firms, specifically deal teams, analysts, portfolio operations staff and IR professionals, where IR stands for investor relations.

**How far along are you with Claude?** Either end of the range qualifies. Anthropic intends the webinar both for someone who is just getting started with Claude and for someone who wants to scale it across a team.

**Does your work match the use cases?** The webinar explains how Claude works inside Excel, PowerPoint, Word and Outlook, and also across those four applications. Its examples of use cases are:

- deal screening;
- going from diligence to IC, the investment committee;
- portfolio monitoring;
- reporting and LP communications, meaning communications with limited partners.

An IR professional would find the closest match in the last item, while someone in portfolio operations would look to the third.

**Does your team need consistent output?** One of the webinar's stated lessons is how to encode a team's screening criteria and memo formats once, so that the whole team gets the same output. That lesson speaks most directly to a viewer who is trying to extend Claude from individual use to a full investment team.